**`claudeAiImport.automatic3pImport`: optional marketplace plugins (Claude Desktop)**

`claudeAiImport.automatic3pImport` took on another job in Claude Desktop v2.42304.0 (2026-10-15). It began to also reinstall the optional plugins that a user had switched on, without asking. The plugins had to come from an optional `allowedPluginMarketplaces` entry that has the same source in both the old organization and the new organization.